An event planner named Theo has a job whose pieces are scattered: vendor quotes in files, dates on his calendar, confirmations in email, and side conversations in a messaging app. He is looking for something that will take on the whole job, where a chat would answer one question at a time. Claude Cowork is the Claude product built for this. A user hands Claude a task, and Claude works across that user's files, calendar, email, messaging app, the web and the other tools the user connects until the job is done. Anthropic suggests beginning with something already on one's plate, so Theo would connect the tools he wants used, point Claude at the relevant folder or thread, and describe what done looks like.